**Q: Screen sharing in the Zoom Video SDK for Web always goes through a canvas, correct? I was going to hardcode that.**

Not always, so ask the SDK first. Before sending or viewing a screen share, check `stream.isStartShareScreenWithVideoElement()` on the media stream. If it returns true, use a video element, and otherwise use a canvas element. Sending begins with `stream.startShareScreen(element)` and ends with `stream.stopShareScreen()`. The partner-built Zoom plugin's web reference sends a share this way:

```typescript
const stream = client.getMediaStream();

if (stream.isStartShareScreenWithVideoElement()) {
  const video = document.getElementById('share-video');
  await stream.startShareScreen(video as unknown as HTMLCanvasElement);
} else {
  const canvas = document.getElementById('share-canvas');
  await stream.startShareScreen(canvas);
}

// Later, to end the share
await stream.stopShareScreen();
```

The same check picks the element for `startShareView` when you receive someone else's share.